A part-time IT administrator at a conservation charity gets three questions from the executive director about the AI tool they are adopting. Who decides which staff can use it? Who decides which outside tools it links to? Does their information train the vendor's models?

For Claude for Nonprofits, Anthropic answers each one. Admins manage who has access. Admins also manage which connectors the organization can use. On training, Anthropic states that "we don't train our models on your data by default," and the words "by default" belong in the administrator's reply. For supporting material, IT teams can find Anthropic's security and compliance documentation in the Anthropic Trust Center. A Claude Academy tutorial, "Claude for Nonprofits: Data handling and your AI use policy," also walks admins through how Claude handles their data.